An office manager, Yusuf, collected twelve staff bios for a company directory. They arrived in different formats, and he has spent an afternoon nudging fonts and colors to make them match.

Claude can take documents in different formats and apply one design, layout and structure across them. Yusuf uploads the bios together in the Claude app and specifies, "use the same template, typography, and color scheme across all of these." Claude then formats them consistently. The approach works for team profiles, product sheets, recipe cards or any collection where visual consistency matters. For a family cookbook, for instance, someone can upload five more recipes, ask Claude to match the first card's layout, typography and color palette exactly, and request a table of contents page.